**Worked example: project files and persistent memory in one Claude configuration**

A writer wants Claude to work with a folder of drafts and to keep information about the project in a persistent store. Model Context Protocol (MCP) servers are the means by which a Large Language Model such as Claude securely reaches tools and data sources. Two of the official reference servers, which were built to demonstrate core MCP features and SDK usage, cover this case. Filesystem handles the drafts. Memory, a persistent memory system based on a knowledge graph, holds the project information.

Both entries go under one `mcpServers` key:

```json
{
  "mcpServers": {
    "memory": {
      "command": "npx",
      "args": ["-y", "@modelcontextprotocol/server-memory@2.2.2"],
      "env": {
        "MEMORY_FILE_PATH": "/path/to/memory.jsonl"
      }
    },
    "filesystem": {
      "command": "npx",
      "args": [
        "-y",
        "@modelcontextprotocol/server-filesystem@2.4.1",
        "/path/to/allowed/files"
      ]
    }
  }
}
```

Each server takes a path, and the two receive it in different places. Memory gets the location of its `.jsonl` file from the environment variable `MEMORY_FILE_PATH`, set inside `env`. Filesystem gets the path of the allowed files as a command argument, placed after `@modelcontextprotocol/server-filesystem@2.4.1` in `args`.

The writer therefore makes two substitutions: `/path/to/allowed/files` becomes the drafts folder, and `/path/to/memory.jsonl` becomes the chosen location of the memory file.

Version numbers are also separate for each package, 2.2.2 for Memory and 2.4.1 for Filesystem. The writer checks each package's npm page for the current version and updates a pin when a security fix is released. Neither pin covers its package's dependencies.